**Q: When did Claude first get the ability to actually execute code inside Claude.ai, and what language did it use?**

Anthropic introduced that ability on October 24, 2024, under the name "analysis tool." It was a built-in feature of Claude.ai that let Claude write JavaScript code and then run it. The purpose, as Anthropic put it at launch, was for Claude to process data, conduct analysis and produce real-time insights. JavaScript was the language named in the announcement. A later update, dated November 5, 2025, said the analysis tool was being replaced by more powerful code execution capabilities.